# Worked Example: Success Targets for a 400-Seat Claude Enterprise Deployment

An organization has licensed 400 Claude Enterprise seats and wants concrete numbers to aim for. Anthropic's Claude Enterprise administrator guide suggests six targets in two categories: activity, which shows whether people use Claude, and impact, which shows whether the use pays off.

**Activity**

- *Weekly active users* should reach 70% of licensed seats. Here that is 0.70 × 400 = 280 people, read from the Admin Dashboard.
- *Messages per user per week* should be 25 or more, as reported in Usage Analytics.
- *Feature adoption* of Projects and Artifacts should reach 40% of active users, measured in Feature Analytics. The base is active users and not seats, so with 280 active users the goal is 0.40 × 280 = 112 people.

**Impact**

- *Time saved* should be 3+ hours per user per week, gathered through a user survey. If all 280 active users reported exactly 3 hours, the total would be 840 hours a week.
- *User satisfaction* should score 4.0+ out of 5.0 in a quarterly survey.
- *Tasks augmented by Claude* should number 5+ per week, based on user self-report.

The three impact figures come from asking people, so the organization has to plan its own surveys. The three activity figures come from dashboards and analytics.

Some of the 400 seats belong to developers who use Claude Code. To see their usage, the admin opens Analytics > Claude Code. Admin monitoring spans all surfaces, covering Claude.ai as well as Claude Code.